**Copying a working Claude Platform on AWS connection to more devices**

After one device running Claude Desktop on 3P connects to Claude Platform on AWS, its settings can be written to a file and deployed to other devices with MDM (mobile device management). Be aware that a configuration using **Static API key** puts the plain-text key on every device that receives it. Besides the app and MDM, this provider can be configured with a bootstrap server or in the Enterprise Admin Console. The control that produces the file is **Export**, in the window opened by **Developer > Configure Third-Party Inference…**.